`metrics` and `goal` in `_state.json` control separate things when a Claude-powered app is hill-climbed against a fixed eval. The report's headline is the first `binary`-kind entry in `metrics`, or `metrics[0]` if none is binary. `goal` holds the target metric or perf field, its direction and the metrics to hold, and `best` is picked against it.

```json
{ "goal": {"target": "quality", "direction": "higher", "hold": ["cost_usd"]},
  "metrics": [
    {"id": "pass",    "kind": "binary", "label": "Pass"},
    {"id": "quality", "kind": "judge"}
  ] }
```

Here `pass` is the headline while the loop optimizes `quality`.